To run many independent Claude API requests asynchronously from Python, submit them together, wait until processing finishes, then pair each outcome with its input using an identifier you chose. Not every result is guaranteed to have succeeded, so check the type before reading the message. In the Anthropic Python SDK, that identifier is `custom_id`, the finished status is `"ended"`, and the three calls are `create`, `retrieve` and `results` under `client.messages.batches`. Here `reqs` is a list of `{"custom_id": ..., "params": {...}}` entries:

```python
batch = client.messages.batches.create(requests=reqs)
while client.messages.batches.retrieve(batch.id).processing_status != "ended":
    time.sleep(10)
messages, misses = {}, []
for res in client.messages.batches.results(batch.id):
    if res.result.type != "succeeded":
        misses.append(res.custom_id)
        continue
    messages[res.custom_id] = res.result.message
```